**My code reads `id` from the response after deleting an external key config, and I assumed that was the canonical field. Why is there also an `external_key_id`, and can they differ?**

They can't differ, but `id` is the one to stop using. In the response of the Claude API's Delete External Key endpoint (`DELETE /v1/organizations/external_keys/{external_key_id}`, beta organization API), `id` is deprecated in favor of `external_key_id`. Both hold the ID of the deleted External Key, and `id` always carries the same value:

```json
{
  "id": "ekey_01AbCdEfGhIjKlMnOpQrStUv",
  "external_key_id": "ekey_01AbCdEfGhIjKlMnOpQrStUv",
  "type": "external_key_deleted"
}
```

Because the values match, switching your code to `external_key_id` gives you the same string you read today.